A custom spinner tip written as an object in `.claude/settings.json` or `.claude/settings.local.json` is not honored by Claude Code, because project and local files contribute only plain string tips. The same goes for a `tipsFile`, `label` or `excludeDefault` placed there. Move those to `~/.claude/settings.json`, pass them with the `--settings` flag, or deploy them in managed settings. This plain-strings-only rule, along with tip objects, `tipsFile` and `label`, needs v2.1.247 or later. All of these belong to the `spinnerTipsOverride` key, which itself may appear in any settings file.